`session.id` and `session.budget.max_list_cost.amount` are both available on the object that the Python SDK returns after creating a budgeted Claude Managed Agents (beta) session. The first is the session's ID, and the second is its spending cap in US cents.

```python
session = client.beta.sessions.create(
    agent=agent.id,
    environment_id=environment.id,
    budget={
        "type": "limit",
        "max_list_cost": {"amount": "125", "currency": "USD"},
    },
)
print(session.id, session.budget.max_list_cost.amount)  # sesn_01... 125
```

The printed `125` stands for $1.25.